The non-lawyer notice in the cease-desist skill of Anthropic's claude-for-legal ip-legal plugin applies to users who are neither lawyers nor registered patent agents. It labels the triage memo on an incoming cease-and-desist letter "CONFIDENTIAL — NOT PRIVILEGED" and says the document is not privileged unless and until a licensed attorney reviews it. The notice warns that forwarding the memo as "privileged" before that review does not make it so and can harm the user if the matter becomes contested.